A solo founder is about to ship a coaching app for desktops, built in Electron with Zoom meetings embedded. To save time, she plans to paste her Zoom SDK credentials into the app's own code and have the app produce its sign-in token itself.

The `zoom-meeting-sdk-electron` skill, from the partner-built Zoom plugin in Anthropic's knowledge-work-plugins repository, says otherwise: "Keep SDK key/secret server-side; generate SDK JWT on backend." The SDK JWT is the token used in the auth stage of a Zoom Meeting SDK Electron app.

For her design, this means that the SDK key and secret stay on her server and out of the Electron app, and that her backend is the place where the JWT is generated. The skill's Authentication Pattern document, `examples/authentication-pattern.md`, covers SDK JWT generation and auth callbacks.